Claude for Financial Services Skills (research preview, waitlist access) work automatically when they are relevant to a task, so no explicit invocation is required. Claude decides which Skill is needed from the request: "Create a DCF model for Company XYZ" triggers the Discounted Cash Flow (DCF) modeling Skill, and "comps analysis for ABC Corp" triggers the comps analysis Skill. To guarantee that a Skill is used, the user can instruct Claude directly, for example by appending "please use DCF skill" to the prompt.